**If the MCP tunnel proxy speaks plain WebSocket, why does my manual Helm install need a server certificate at all, and what hostnames go on it?**

The listener is plain WebSocket, but TLS is carried inside that stream. This is called inner TLS, and it uses the server certificate you generate. For MCP tunnels on Claude Platform (research preview), the certificate's subject alternative name (SAN) must contain the wildcard `*.<tunnel-domain>`. Claude reaches your servers at subdomains such as `docs.<your-tunnel-domain>`. Anthropic's example extension file names the bare domain as well as the wildcard, with `TUNNEL_DOMAIN` exported to your tunnel's domain:

```
subjectAltName = DNS:${TUNNEL_DOMAIN},DNS:*.${TUNNEL_DOMAIN}
```